`client_tool_results` is the `url_sources` key that decides whether the Claude API's web fetch tool may use URLs returned by client-side tools. Its default, `"all"`, accepts them even when a result merely echoes text Claude produced: a tool that runs Claude's code and prints a URL, a command that prints its input, or an error message quoting it. The value `"none"` removes every client-side tool result as a source.

```json
{
  "type": "web_fetch_20260318",
  "name": "web_fetch",
  "url_sources": { "client_tool_results": { "type": "none" } }
}
```